A fourth-grade teacher wants a quick fractions check for tomorrow. She needs one thing she can print for the class and another she can keep on her desk, and she wonders what format she will get back.

The `k12-check-for-understanding` skill, in Anthropic's GitHub repository anthropics/k12-teacher-skills, builds a formative check of 1–3 items for a math standard. Its output reference file, `references/output.md`, tells Claude to produce every check as two separate self-contained `.html` files. A single combined file is never allowed, and neither is markdown.

The names follow the patterns `cfu_[topic-slug]_student.html` and `cfu_[topic-slug]_teacher.html`. The topic slug is a few lowercase words joined by hyphens, such as `equivalent-fractions`. For her topic, the pair would be:

```
cfu_equivalent-fractions_student.html
cfu_equivalent-fractions_teacher.html
```